A computer science student named Zoe wants a rule about forced recursive deletes in her coursework folders. In Claude Code she opens the permissions screen, types `rm -rf` as the rule, and is surprised when it isn't accepted.

The refusal is deliberate. Claude Code 2.1.332 (November 25, 2026) improved the `/permissions` command so that it refuses a rule that would be skipped at the next start, and shows the reason. The release's own example matches her entry: `rm -rf` with no tool name.

Without the check, Zoe could have walked away believing the rule was in place, only for Claude Code to skip it the next time it started. She should read the reason that `/permissions` displays and enter the rule again with the name of the tool it applies to.